**Q: Building a Claude chatbot on MongoDB Atlas vector search. Can the question's embedding be any size, as long as it's a vector?**

The size has to match the index. In the RAG system of the Claude Cookbook tutorial "How to build a RAG system using Claude and MongoDB" (March 2024), the dimensions of the user query embedding need to match the dimensions set in the vector search index definition on MongoDB Atlas. The tutorial's index, named `vector_index`, sets that value in `numDimensions`:

```json
{
  "fields": [{
    "numDimensions": 1536,
    "path": "embedding",
    "similarity": "cosine",
    "type": "vector"
  }]
}
```

With this definition, the query vector needs 1536 dimensions. The tutorial embeds both the stored article descriptions and the user queries with VoyageAI's `voyage-large-2` model.